**Two file names that break a plugin's scan**

A plugin synchronized from Git can hold both `Read.md` and `read.md`. Paths that differ only in letter case, Unicode normalization, or trailing dots and spaces can make the content scan refuse the archive, and very repetitive content can too. Nothing in the files gets examined then, so you learn nothing about their content, and a repeat scan is no use. Rename one of the clashing files and store a new version. The Plugins API reports this situation as `status` `errored` with `reason` `scan_invalid_archive`.